**Copied a thinking example from an old tutorial, Fable 5.1 returns 400**

*New to the Claude API, using the Ruby gem. The tutorial passes `thinking: { type: "enabled", budget_tokens: 4000 }`. Is my number wrong?*

The number isn't the issue; the parameter is. `budget_tokens`, the manual thinking budget, has been removed on Fable / Mythos 5, 5.1 and 5.2, on Opus 4.7 and later, and on Sonnet 5 and later. Sending it to any of those returns a 400. On Opus 4.6 and Sonnet 4.6 it is deprecated rather than removed.

Use adaptive thinking instead. It's the mode for Fable / Mythos 5/5.1/5.2, Opus 4.6+ and Sonnet 4.6+, so replace the tutorial's argument with:

```ruby
thinking: { type: "adaptive" }
```

The budget style belongs to models older than those.